**Q: How much engineering time should I estimate for a cost-driven move to a newer Claude model? My manager wrote "five minutes, one config line."**

Estimate it as a migration, because the reason for the upgrade doesn't shrink the work. A Claude API workload moving to a newer model needs three things beyond the new model string:

1. Handle the new model's breaking changes.
2. Audit the prompts again, including skills and tool descriptions.
3. Sweep effort again, meaning test several effort settings, starting from the new model's own default and not from the level tuned for the old model.

The sweep is tied to the money: in Anthropic's published runs the cheapest upgrade was often the new model at lower effort. A saving isn't guaranteed, so include time to measure it.